**The tweak didn't take effect**

Ingrid, a research software engineer, had Claude build a branch indicator for Claude Code and then asked for a shorter label. The display stayed the same, and a line beginning with `git-branch` appeared in the transcript saying the change didn't load. She was about to open the code and debug it herself.

The indicator is a mod, a Claude Code plugin whose code runs on events (v2.1.287 or later), and `git-branch` is its name. To adjust a mod that Claude wrote, Ingrid tells Claude what to change. When a transcript line that starts with the mod's name reports that the change didn't load, she asks Claude for a fix and pastes that line into her message. Pasting it is what lets Claude see the line.